**Keeping important details in a long-running Claude workflow**

When a long task depends on details from earlier turns, three design choices reduce what disappears during summarization. Tell Claude in a custom summary prompt which information must survive. Raise the token threshold so that summarization happens less often and more raw history stays available. Break the work into modular phases that each rely on a summary instead of raw details. The November 2025 Claude Cookbook recommends these measures against the information loss that comes with context compaction in the Anthropic Python SDK.